With one afternoon to understand an unfamiliar codebase, a contractor opens riv2025-long-horizon-coding-agent-demo, Anthropic's archived repository from AWS re:Invent 2025, and asks where to begin. Its onboarding guide ranks ten files to read first, and these four lead the list.

1. `bedrock_entrypoint.py` is the orchestrator and covers container startup and GitHub mode setup.
2. `claude_code.py` runs to about 2000 lines and holds the agent session loop, the state machine and message construction.
3. `src/security.py` is the enforcement layer, which the guide says to understand before touching anything else.
4. `src/config.py` holds the constants: the model default, ports, bash command allowlists and blocked patterns.

The guide's fifth pick is `prompts/canopy/BUILD_PLAN.md`, which states what the agent is asked to build.